Agent archival and agent deletion both end with the agent's scheduled deployment archived in Claude Managed Agents (beta), though on different timelines. Archiving the agent archives the deployment as part of the same operation. Deleting the agent takes effect later, when the next scheduled trigger finds the agent missing and archives the deployment. In neither case is a deployment run recorded.